**Reading a page of roles from the Claude API**

Code that processes a role listing has three questions to answer: which roles came back, whether any remain, and how to reach them. The beta List RBAC Roles endpoint, `GET /v1/organizations/rbac_roles`, which serves Claude Enterprise organizations only, answers each with one top-level field. The roles themselves, as `BetaRBACRole` objects, are in the array `data`. Whether further results lie past the current page is the boolean `has_more`. The opaque cursor for the following page, a string or null, is `next_page`.